Because chat surfaces stack attachments with the newest first, the order of attachment decides which file a teacher sees at the top. To put the lesson plan there, Claude is told to attach it after the other files, such as student materials, while delivering the whole set of Word documents together. This ordering rule is part of the Word path of `k12-lesson-plan-creation`, a K-12 teacher skill in anthropics/k12-teacher-skills.